A payments-hardware company plans to quote "what engineers asked Claude Code" in its onboarding guide, so a script collects every user-role message. Among the results is a long list of repository conventions that nobody remembers typing.

User-role content in a Compliance API local session transcript (Claude Enterprise only) is not limited to typed prompts. Project instruction files such as `CLAUDE.md` show up as ordinary user-role content. Skill content shows up too when the client sends it as message content, and nothing distinguishes it from other user text.

The `role` field therefore cannot isolate what a person wrote. One practical filter is to compare user text against the team's own `CLAUDE.md` files and skills and set matches aside, then have someone review the remaining quotes before they go into the guide.